**Choosing a server: local repository work or platform automation**

If the task for a Claude Agent SDK agent stays within a repository on the machine, like reading its log or making a branch, the Git MCP server is the fit. If the task reaches into the hosted platform, like managing pull requests or monitoring CI/CD workflows, or if it replaces a sequence of manual steps on GitHub, the official GitHub MCP server is the one to connect. Both are servers for MCP (Model Context Protocol), the open-source standard that links agents to external systems.